`mcp_tool_use` blocks are the response content blocks that record Claude's calls to Model Context Protocol (MCP) tools through the Messages API's beta MCP connector, and each one carries a `server_name`:

```json
{
  "type": "mcp_tool_use",
  "id": "mcptoolu_014Q35RayjACSWkSj4X2yov1",
  "name": "echo",
  "server_name": "example-mcp",
  "input": { "param1": "value1", "param2": "value2" }
}
```

When a developer sends such a block back to Claude Opus 5.6 or Claude Sonnet 5.6, the API checks that server name too. If it is empty, too long or contains an unsupported character, the request gets a 400 with error code `mcp_server_name_invalid`, whose message spells out the limits.